**Blocked skills and who can override them**

A blocked skill is one that **Skill and plugin security scanning** on the Claude Enterprise plan found to contain malicious content. The person who uploaded it can't override the block. There is an exception for uploaders who are an Owner, who are a Primary Owner, or whose role has the Libraries permission set to "Can manage."